`https://platform.claude.com/workspaces/default/agents/sessions/<session ID>` is the address of a Claude Managed Agents session's trace. The `default` segment applies to an API key in the Default workspace; for a key in any other workspace, replace it with the workspace ID. With the Anthropic Go SDK, the last segment comes from `session.ID` on the object returned by `client.Beta.Sessions.New`.

```go
fmt.Printf("Trace: https://platform.claude.com/workspaces/default/agents/sessions/%s\n", session.ID)
```